**We acquired a company with a big pile of contracts and I don't know which to look at first. How does the corporate-legal plugin's integration-management skill sort them?**

The skill, in Anthropic's anthropics/claude-for-legal repository, places each contract in one of four tiers. Tier 1 is a Required Consent, meaning one named in the purchase agreement's Required Consents schedule. Tier 2 covers contracts that are material and require consent. Tier 3 holds contracts with a change-of-control (CoC) provision, and tier 4 is for those that auto-assign. Each contract also gets an `assignment_mechanism`, and the tracker notes whether the list came from a repository, a manual upload or the disclosure schedule:

```yaml
  source: "[repository / manual-upload / disclosure-schedule]"
```

```yaml
  assignment_mechanism: "[auto-assign / consent-required / coc-provision / silent]"
  tier: 1   # 1=Required Consent, 2=material+consent-required, 3=CoC, 4=auto-assign
```